An indie developer wants to revive a text-adventure game from an old hackathon. The narrator calls `claude-2.1`, the hint system calls `claude-2.0`, and both requests fail on the Claude API. Neither name says Opus, Sonnet or Haiku, so she can't tell which current family to pick.

Anthropic answered that in its deprecation history: the recommended replacement for both Claude 2 (`claude-2.0`) and Claude 2.1 (`claude-2.1`) is an Opus model, `claude-opus-4-8`. The two models were deprecated on January 21, 2025 and retired on July 21, 2025. A retired model is no longer available, and requests to it fail, so falling back from one of these IDs to the other won't help.

She changes both the narrator and the hint system to `claude-opus-4-8`, then plays through the game to test how Claude Opus 4.8 handles her prompts.